**Q: How do I make a built-in tool prompt for approval every single time in Code? Claude Desktop on 3P.**

Set the tool to `"ask"` in the `builtinToolPolicy` key. In Code sessions, each call to a tool marked that way needs approval. Claude Desktop on 3P treats this as always applied: it passes the setting directly to the Claude Code process, where user-level Claude Code settings and a separately deployed `managed-settings.json` can't override it.

Rules scoped to a tool's arguments take another route. Something like `Bash(curl *)`, which names a command pattern and not the whole tool, is applied to the session as managed policy instead of being always applied. Keep the two kinds of entry apart in your head when you reason about what can override them.